To get a bug fixed quickly in a GitLab project, a developer can describe it in an issue comment or a merge request (MR) comment, such as `@claude fix the TypeError in the user dashboard component`. Claude finds the bug and writes the fix. The result arrives in one of two ways: as an update to the branch, or as a new MR. The feature that handles such comments is Claude Code GitLab CI/CD, which is still in beta and reacts to `@claude` once the optional mention-driven triggers have been configured.